One unreachable tool should not cost a user their whole daily or weekly summary. If a connected source fails, the digest is still to be generated, as well as it can be from the sources that remain available, with a note naming what could not be reached and listing what was successfully included. That rule is given to Claude in the digest skill of the Enterprise Search plugin, in Anthropic's anthropics/knowledge-work-plugins repository.